**Reading a repository with Claude on the Free plan**

A paid plan isn't required for Claude to read code from GitHub. Someone on the Free plan, like users of every other Claude plan, can use the GitHub integration. Public repositories are supported, and so are private repositories once the user has granted access to them. Members of a Team or Enterprise organization should know that GitHub must be turned on for their organization before they can connect a GitHub account.